A memory import in Claude's legacy memory experience shows its results within 24 hours: once the import is complete, your updated memory appears inside that window. The legacy experience is still used by a small number of Team and Enterprise organizations, and you have it if you see **Memory** in **Settings > Capabilities** or a **Generate memory from chat history** setting. Imports are experimental, so Claude may not always successfully incorporate what you brought over from another AI provider.